**I've never worked with the customer-side routing profiles in Zoom Contact Center. What does the API call them, and how do I fetch or edit one?**

The API's term is consumer routing profile. To work with a single one, use `/contact_center/consumer_routing_profiles/{consumerRoutingProfileId}`: GET reads it (`Getaconsumerroutingprofile`), PATCH updates its details (`Updateaconsumerroutingprofile'sdetails`) and DELETE removes it (`Deleteaconsumerroutingprofile`).

The collection path `/contact_center/consumer_routing_profiles` accepts GET to list the profiles (`Listconsumerroutingprofiles`) and POST to create one (`Createaconsumerroutingprofile`). These five operations appear under the Routing Profiles tag in the Contact Center reference of the partner-built Zoom plugin (`anthropics/knowledge-work-plugins`), alongside five matching operations for agent routing profiles.